**Textbook passage: why a Claude API turn can end before its tools have finished**

Tools on the Claude API divide by who executes them. A client tool runs in the developer's code. Claude requests it with a `tool_use` block and the developer replies with a `tool_result`. User-defined tools belong here, and so do Anthropic-schema client tools such as the Bash tool. A server tool, such as web search, is run by Anthropic. It appears as a `server_tool_use` block with an `id` beginning `srvtoolu_`, and the developer never writes a `tool_result` for it.

Server tool calls execute inside a server-side agentic loop that the API drives. The application has no execution work to do for them, yet it can still receive a response in which the turn is unfinished. This happens in two ways, each with its own stop reason.

The first is `pause_turn`. On a long-running turn, the API might pause its loop and return what it has so far. The paused content can end on a `server_tool_use` block whose tool has not executed. The continuation request must therefore define the same tools, and the API returns a validation error if that pending tool is absent.

The second is `tool_use`, which means that Claude called one of the developer's client tools. When the same group of parallel calls also contains a server tool, for example `web_fetch` beside a user-defined `run_command`, the client tool takes precedence. The API returns immediately without running `web_fetch` and executes it only after the next request supplies the client `tool_result` blocks.

An unanswered `server_tool_use` block can thus appear under either stop reason. Under `pause_turn`, the application passes the paused response back as-is. Under `tool_use`, it runs its own tools and sends their results.